**Was Claude Opus 5.5 the first Anthropic model Factory was willing to run at medium effort by default?**

It was. Factory, a company that builds AI coding agents for the enterprise, had historically defaulted to high effort, the setting that decides how much a model reasons before it answers. On Factory's internal evals, Claude Opus 5.5 at medium effort matched Claude Opus 5 at high effort, and it did so with 20 to 25% fewer output tokens. That result made Opus 5.5 the first Anthropic model Factory would default to at medium effort. The comparison comes from Factory's own internal testing.